For Claude Code to recognize a plugin at all, the plugin's manifest has to be in one specific place. According to the manifest reference that ships with the plugin-structure skill of Anthropic's plugin-dev plugin, a plugin whose manifest is missing or misplaced goes unrecognized. The correct spot is a `.claude-plugin/` directory directly under the plugin root, holding a file called `plugin.json`, which makes the full required path `.claude-plugin/plugin.json`.